**Watch (Claude Code `/ship` and `/steward`)**

A watch is Claude's ongoing work on your pull request. In Claude Code it begins in one of two ways: after the review that `/ship` performs, or when you type `/steward`. There are cases in which no watch starts, and Claude then explains the reason. Such a message can contain `/steward didn't start.`, `I can't watch`, or `is running on pull request`.